Gathering every listed file that came from Claude in a Claude Enterprise chat means reading two fields per assistant message in the Compliance API's Get chat messages response. In Python, with `chat` as the parsed JSON:

```python
for message in chat["chat_messages"]:
    if message["role"] == "assistant":
        tool_output = message.get("generated_files") or []
        handed_over = message.get("files") or []
```

Files that Claude gave the user from a session in the cloud can be in `files`. A PDF, spreadsheet or slide deck created through tool use during the conversation is listed in `generated_files`.